**Routing and tenant values for Claude Desktop 3P model requests**

When an organization needs Claude Desktop 3P to send a routing value or a tenant value along with its requests, that value can be saved centrally and delivered to every user's app. Because the value is both stored by the Anthropic-hosted Enterprise Admin Console and handed out to the apps, it must never be a secret. The setting for these non-secret values is the console's request headers.